**A password pasted in turn three has to go**

A user pasted a password early on, Claude quoted it later, and an API-written summary picked it up too. If you must delete it, do so even though editing history costs thinking on Claude models with preserved thinking. Scrub turn three and the later quote. Discard the compaction block that holds that summary and begin with one you write. All `thinking` and `redacted_thinking` blocks after turn three's paste are deleted as well. On the Claude API, safety and privacy outrank preserved thinking.